**Why a protected MCP server answers 401 to a request with a token**

A client can attach an access token to its HTTP request and still receive `401` from a Model Context Protocol (MCP) server. That status is what an invalid or expired token gets. It comes from token validation, which runs ahead of any processing of the request. During that check the MCP server verifies the token and makes sure that it was issued for this server rather than for a different one.